# Questions from administrators about Claude Code sandbox settings

**Can a developer set the bubblewrap location in personal settings?**
No. `sandbox.bwrapPath` is a managed-only key, so it goes in the settings your organization deploys, such as `managed-settings.json`. It exists for Linux and WSL2 machines where bubblewrap is installed outside `PATH`, for instance a vendored copy on an air-gapped host.

**When does Claude Code use that path?**
Both the startup dependency check and the wrapping of every sandboxed command use it.

**Is there a matching key for `socat`?**
Yes. `sandbox.socatPath` tells the sandbox network proxy which `socat` to use. It is likewise managed-only and limited to Linux and WSL2.

```json
{
  "sandbox": {
    "enabled": true,
    "bwrapPath": "/opt/admin/bwrap",
    "socatPath": "/opt/admin/socat"
  }
}
```

**Why did a relative path have no effect?**
Each key requires an absolute path. Claude Code discards a relative one and looks for `bwrap` or `socat` on `PATH`, exactly as it does when the key is absent.

**Which ripgrep does the sandbox run if we configure nothing?**
It runs the same binary as Claude Code, which is the bundled ripgrep unless `USE_BUILTIN_RIPGREP` is `0`. The `sandbox.ripgrep` key, in user or managed settings, overrides that choice.

**Can we let our macOS users clone repositories from inside the sandbox?**
On Claude Code v2.1.346 or later, set the Boolean `sandbox.allowNewRepositories` to `true` in managed or user settings; it defaults to `false`. Sandboxed commands can then clone or create a Git repository in a new folder at most two levels into the working directory, like `lib` or `vendor/lib`. Dot-prefixed paths such as `.build/lib` are still refused, and the sandbox becomes weaker.